**Q: The closing-checklist status report is just a list of tasks and dates, so I can forward it to the other side and our business teams without worry, right?**

No. The Mode 4 "what's blocking" report from the closing-checklist skill, in Anthropic's claude-for-legal corporate-legal plugin, carries a notice on exactly this point. It says the report is derived from the purchase agreement, diligence findings and internal deal records, and inherits their privilege and confidentiality status. It warns that distribution beyond the privilege circle, naming the counterparty and broader business teams, can waive privilege, and it says: "Confirm the distribution list before sending." Above that notice, the report opens with a work-product header whose content differs depending on the user's role.